**Cost basis strategies in TRES Finance**

When an organization sells part of a crypto holding that it acquired in several purchases, or lots, a rule has to determine what the sold units cost. TRES Finance calls this rule the cost basis strategy. The tres-cost-basis skill, part of the TRES Finance plugin for Claude Code, works with the six values of the `CostBasisStrategy` enum: `FIFO`, `FIFO_IMPAIRMENT`, `LIFO`, `AVG`, `MAX_GAINS` and `MAX_LOSSES`.

Two of them order lots by acquisition time. FIFO (first-in, first-out) sells the earliest acquired lots first, and LIFO (last-in, first-out) starts from the most recently acquired lots. FIFO_IMPAIRMENT is FIFO with impairment accounting support. AVG uses the weighted average cost across all lots.

The remaining two order lots by cost. MAX_GAINS sells the lowest-cost lots first, which maximizes realized gains. MAX_LOSSES does the reverse: by selling the highest-cost lots first, it maximizes realized losses, the approach associated with tax-loss harvesting.

An organization has a default strategy and may also have date-specific overrides. The skill reads both with one GraphQL query:

```graphql
query GetCostBasisStrategyByDate {
  getCostBasisStrategyByDate {
    response {
      strategyPeriods {
        startDate
        endDate
        strategy
      }
      defaultStrategy
    }
  }
}
```

Inside `response`, `defaultStrategy` names the default method, and each entry in `strategyPeriods` is an override with its own `startDate`, `endDate` and `strategy`.